**Q: Do I have to type a name after `/rename` in Claude Code? And does it affect my terminal tab?**

No name is required. Claude Code 2.1.41, released February 13, 2026, improved `/rename` so that calling it without arguments generated a session name automatically from the conversation context:

```text
/rename
```

The tab behavior came a few days later. Version 2.1.47 (February 18, 2026) made `/rename` update the terminal tab title by default. These were separate releases, so a version from 2.1.41 up to 2.1.46 had the automatic naming but not the default tab title update. Run `claude --version` to see which of the two changes your installation includes.